**Q: I'm wrapping an API with a couple hundred operations. I assume each one becomes its own MCP tool?**

Not under the guidance in Anthropic's `build-mcp-server` skill from the mcp-server-dev plugin. The skill chooses the tool-design pattern for a Model Context Protocol (MCP) server by counting its distinct actions. One tool per action is the pattern for small servers, with under about 15 actions. For dozens to hundreds of actions, such as wrapping a large API surface, it recommends the search + execute pattern. A couple hundred operations falls in that second group. The skill notes that how tools are carved matters because tool schemas land directly in Claude's context window.